**`.claude/hooks/` and `.claude/settings.local.json`: what and when**

`.claude/hooks/` holds the hook scripts in the Claude Cookbook chief of staff setup for the Claude Agent SDK. A hook is a script that runs automatically on events such as tool calls, and the script defines what behavior is executed. `.claude/settings.local.json` holds the hook configuration, which defines when a hook is triggered. The example uses these two files:

```text
chief_of_staff_agent/.claude/hooks/report-tracker.py
chief_of_staff_agent/.claude/settings.local.json
```